Sixty minutes of cache life instead of five takes one added property in Claude API prompt caching. An entry lasts 5 minutes unless the request says otherwise, which can be short for a tool whose users return to the same long prompt after a coffee break. The setting that changes this is the time-to-live, named `ttl`, placed in the content block's `cache_control` object. These two TypeScript values show the difference:

```typescript
cache_control: { type: "ephemeral" }            // 5 minutes (default)
cache_control: { type: "ephemeral", ttl: "1h" } // 1 hour
```